**Quick one for a design review: on Claude Platform on AWS, do Managed Agents and the Messages API differ in how they support safety refusals?**

They differ in status, and they match in models. Classifier refusals, where a safety check on a request or response declines it, are in beta for Managed Agents on Claude Platform on AWS, whereas the Messages API there has them as available. They are always on in both APIs.

One list of nine models serves both: Claude Fable 5.2, Claude Fable 5.1, Claude Fable 5, Claude Opus 5.6, Claude Opus 5.5, Claude Opus 5, Claude Sonnet 5.6, Claude Sonnet 5.5 and Claude Haiku 5.5. Your review can use that single list and mark the Managed Agents row as beta.